**How much prompting does Claude Opus 4.8 need to stay clear of "AI slop" front ends? A colleague insists on the full-length skill text.**

Less than previous models needed. "AI slop" is the name users give to generic design patterns, and your colleague's habit comes from earlier models, for which Anthropic recommended a lengthier prompt snippet in the frontend-design skill. Claude Opus 4.8 produces distinctive, creative front ends with more minimal guidance.

One caveat: Claude Opus 4.8 still has a persistent house style of cream backgrounds, serif display type, and a terracotta or amber accent. To move away from it, write a concrete design spec or ask the model to propose visual directions before building.